**Q: I opened the transcript viewer in Claude Code and pressed Ctrl+E to expand everything, but nothing happened. Also, how do I get out of this view?**

To leave, press q, Ctrl+C or Escape. All three are defaults for `transcript:exit` in the `Transcript` keybinding context, which applies while the transcript viewer is open.

As for Ctrl+E, it's the default for `transcript:toggleShowAll`, which toggles showing all content. That action applies only in Claude Code's classic renderer. If you're using fullscreen rendering, the transcript viewer has no show-all toggle, which would explain why the key did nothing. Assigning `transcript:toggleShowAll` to another key in `~/.claude/keybindings.json` won't add the toggle to fullscreen rendering.